**Must the issuer, service account and rule for GitHub Actions federation be created one by one through API calls? We'd like to click through it once and maybe script it later.**

Both routes are open. For the guided one, go to the Workload identity page of the Claude Console at `platform.claude.com/keys/workload-identity`, click **Connect workload**, and choose the **GitHub Actions** tile. A wizard then takes you through the Anthropic side of Workload Identity Federation: it registers the issuer (GitHub's token service), creates a service account, and creates a federation rule, which determines the workflow runs that can authenticate to the Claude API. The wizard builds these resources for you.

When you want to script the setup, use the Admin API. The issuer and rule values are the same whether you type them into the wizard or send them to the Admin API.